A wedding planner prepares a slide deck for each couple and sends it out as a PDF. Sometimes she starts from nothing, and sometimes she reopens last month's file. Her question is whether Claude can handle the deck as a whole file on her Mac, from beginning to hand-off.

Five tools in the PowerPoint (By Anthropic) extension work at the level of the whole presentation in Microsoft PowerPoint on macOS. For a fresh deck there is `create_presentation`, and for an existing one there is `open_presentation`. Work is kept with `save_presentation` and the deck is shut with `close_presentation`. The fifth, `export_pdf`, matches the format she sends to clients. Those five are part of the extension's 11 tools, and the other six deal with slides and their content. Access to PowerPoint requires her explicit permission through macOS security prompts first.